**Q: I'm new to this plugin. Once Claude has ranked my leads, how does it wrap up, and how will I know what to ask for next?**

The lead-triage skill in Anthropic's Small Business plugin gives Claude a set way to close. First comes a single line on what the triage produced. Next comes the most relevant next step, given with its trigger phrase, which is the wording the owner can say to start it.

Usually that step is "call list" (`/call-list`), which adds calendar blocks around the ranking. The skill's description explains the link between the two: a request to turn ranked leads into a call list with time blocked on the calendar routes to `/call-list`, which runs lead-triage first and then books the time.